If a Common Room run fails because a connected provider's quota has been reached, the remedy is to wait until the quota resets and then rerun the contacts that failed. If a contact fails for lack of an email address or phone number, that contact can be skipped, or the missing detail can be found and saved first. Both fixes are listed for Claude in contact-actions, a skill in the partner-built Common Room plugin in Anthropic's knowledge-work-plugins repository.